A fleet-maintenance dashboard turns mechanics' notes into JSON records and has never checked the result, because the API enforced the schema on Claude Opus 5.5. The company's organization uses customer-managed encryption keys (CMEK), and the team is moving this job to Claude Fable 5.2.

Schema enforcement comes from structured outputs, and the CMEK setting changes what is available. In an organization with CMEK, Claude Opus 5.5 supports structured outputs and Claude Fable 5.2 doesn't. Each request moved to `claude-fable-5-2` needs two things removed: `strict: true` and `output_config.format`. The checking then falls to the dashboard's own code, which should validate the model's output, for instance by parsing the JSON and confirming required fields, before a record is saved. Requests that stay on Claude Opus 5.5 can keep both settings.